Letting AI agents manage, optimize and report on TikTok advertising "through simple, structured instructions" is the stated aim of one Model Context Protocol (MCP) server in the Claude marketplace. It pursues that aim by turning four advertising functions into tools, namely creative operations, audience configuration, performance reporting and campaign management. The claim that these tools are reliable and production-ready comes from the marketplace listing itself. The server in question is the TikTok for Business MCP Server.